No second model steps in automatically after a refusal on the Claude API. The refused request stops there unless the caller opted in to refusal fallbacks ahead of time. Because of this default, a Ruby developer writing fresh code against Claude Fable 5.2 should treat opting in as standard practice. Where the provider supports it on the server, the way to opt in with the Anthropic Ruby SDK is the beta `fallbacks` parameter.

```ruby
message = client.beta.messages.create(
  model: :"claude-fable-5-2",
  max_tokens: 16000,
  messages: messages,
  betas: ["server-side-fallback-2026-07-01"],
  fallbacks: [{model: "claude-opus-4-8"}]
)
```